**Q: Which Claude Code permission rule controls whether Claude can read artifacts? My bare `WebFetch` deny isn't stopping it.**

Artifacts are the pages the Artifact tool publishes on claude.ai, and a bare `WebFetch` rule in `deny` or `ask` doesn't apply when the Artifact tool reads them. That has been the behavior since Claude Code v2.1.268.

You need a `domain:` rule that covers `claude.ai` or the `*.claudeusercontent.com` content host. `WebFetch(domain:claude.ai)` and `WebFetch(domain:*)` both qualify. As a deny rule it blocks each read; as an ask rule it prompts before each one.

```json
{
  "permissions": {
    "deny": ["WebFetch(domain:claude.ai)"]
  }
}
```

When a read gets blocked, the denial names the rule responsible.